**Design note: storing Analytics cost dimensions in a warehouse table**

Our loader pulls from `GET /v1/organizations/analytics/cost`, the Claude API's Get Cost By Dimension endpoint. It is in beta (`anthropic-beta: analytics-usage-cost-2026-08-24`), requires a `read:analytics` or Admin API key, and rejects organizations with HIPAA readiness enabled.

**Record the `group_by[]` list with every load.** The fields below are null whenever they were not grouped, and most can also be null for a reason of their own. The stored list tells the two cases apart.

| Column | Values | Null although grouped |
|---|---|---|
| `context_window` (pricing tier) | `"0-200k"`, `"200k-1M"` | Rows with no tier, such as code execution |
| `inference_geo` (inference region) | `global`, `us` | Region not set; matched by `inference_geos[]=not_available` |
| `service_tier` | `batch`, `flex`, `flex_discount`, `priority`, `priority_on_demand`, `standard` | Usage with no tier, for example code execution |
| `workspace_id` | Tagged workspace ID | A Claude Enterprise organization's default (and only) workspace |
| `user_profile_id` | Tagged `uprof_` ID | Usage that named no profile |

A Claude Platform organization's default workspace does come back with its ID. `speed`, the inference speed mode, takes `fast` or `standard`. `organization_id` is a UUID that identifies the child organization on a parent organization's report across its children.

**Keep tags as nested data.** `group.tags` holds one value per grouped tag beneath its namespace, for example `{"claude_project": {"cost_code": "CC4410"}}`. Usage with no value for a key gets null there. Because keys match without regard to case, a row may return a key cased differently from the request, so the loader compares keys case-insensitively.

**Preserve unknown labels.** In the `claude_apps` namespace, a value that is not one of the key's values is shown as `anthropic:unknown:<id>`, where `<id>` is the value's ID, or as `anthropic:unknown` when it has none. The endpoint accepts these labels as filters, so we store them verbatim.